Model railway hobbyists describe a spare room, and a layout app asks Claude for a track plan. To make the wait feel shorter, the developer shows elapsed seconds, though users say a clock tells them nothing about whether any work is being done.

The Claude API can stream an estimated thinking token count, a beta feature that shows how much Claude has thought so far. Sending the `thinking-token-count-2026-05-13` beta header on a streaming request adds an `estimated_tokens` field to `thinking_delta` events, which belong to thinking blocks. Each value approximates the reasoning tokens since the previous estimate, or is `null`, so the app adds the numbers and displays the sum.

Claude Opus 5.6 and Claude Sonnet 5.6 supply estimates with any `display` value. Other models supply them with every value apart from `"summarized"`. Billed tokens are read from `usage`.